Priya runs engineering at a tutoring startup and wants a container for what her agents remember, plus an admin screen that shows every such container. She had started sketching hand-written HTTP calls for both jobs.

The Anthropic TypeScript SDK already covers this with memory stores, which live in its beta namespace at `client.beta.memoryStores`. Calling `create({ ...params })` sends POST /v1/memory_stores and gives back a `BetaManagedAgentsMemoryStore`. Calling `list({ ...params })` sends GET /v1/memory_stores and gives back a `BetaManagedAgentsMemoryStoresPageCursor`, which suits the admin screen.

```ts
// client is the SDK client; each params object holds that call's parameters
const store = await client.beta.memoryStores.create({ ...createParams });
const stores = await client.beta.memoryStores.list({ ...listParams });
```

Both calls share one path and differ only in HTTP method. Priya must include the `beta` segment, since these methods are part of the SDK's beta surface.